Claude Sonnet 4.6 and Claude Opus 4.6 were both trained on data up until August 2025. That month is the knowledge cutoff for each, meaning the date their training data reaches. The two models may not be aware of events or information from after August 2025, and a user who asks either one about more recent events may not get accurate information.